**The `screenshot` method should return one fixed size**

The `screenshot` method of a driver for the beta computer toolset (Python and TypeScript SDKs) supplies the image whose pixels Claude's coordinates refer to. Its output may differ in size from the display, under two rules. Every full screenshot in a session has the same dimensions, and those dimensions share the display's aspect ratio. For a 2560x1440 display, 1280x720 qualifies. A driver that returns a size other than the display's must also convert points in both directions.

```python
SCREENSHOT_SIZE = (1280, 720)  # the size of every full screenshot the driver returns
DISPLAY_SIZE = (2560, 1440)
```